A language-tutoring app runs lessons that last for hours, and its developer needs to shorten the history. She wants Claude to keep the reasoning behind the last few exercises while the opening hour shrinks to a recap.

On Claude API models with preserved thinking, such as Claude Opus 5.6 and Claude Sonnet 5.6, changing an earlier message can invalidate the thinking blocks that follow it. The request then fails the prefix check, which tests what came before those blocks, and can return a 400 error.

On-demand compaction fits her goal: the API itself writes the summary and returns it as a compaction block. She places that block at the start of `messages`, deletes the messages it covers, and leaves the recent turns after it with their thinking. Compaction has its own conditions for kept thinking, and her requests must meet them for those turns' reasoning to survive.